**My Claude Code channel only listens on 127.0.0.1, so nothing but my own scripts can hit it, right?**

That's mistaken: a web page open on the same machine can reach the port too. The TypeScript `webhook.ts` example for Claude Code channels (research preview MCP servers that push events into a session) checks two headers at the top of its request handler:

```ts
const local = /^(localhost|127\.0\.0\.1)(:\d+)?$/i.test(req.headers.get('host') ?? '')
if (!local || req.headers.has('origin')) return new Response('forbidden', { status: 403 })
```

Browsers attach `Origin` to a POST or a cross-site read, so any request carrying it is refused. DNS rebinding leaves a `Host` value that isn't local, so anything other than `localhost` or `127.0.0.1`, with an optional port, also gets a 403.